**Skills and hooks in Claude Code 2.1.152**

Claude Code 2.1.152, released on May 27, 2026, widened what two extension points could do: skills, which Claude Code finds by scanning skill directories, and hooks, which run when a named event occurs in a session.

The first change concerned discovery. The release added the `/reload-skills` command, which re-scanned the skill directories without restarting the session. Hooks received a matching ability: a `SessionStart` hook could now return `reloadSkills: true` to trigger a re-scan. The case this served was a hook that installs skills itself. By returning the flag, the hook made those skills available in the same session in which it ran.

`SessionStart` hooks also gained control over naming. A hook could set the title of the session through `hookSpecificOutput.sessionTitle`, and this worked both on startup and on resume.

A new hook event, `MessageDisplay`, arrived in the same version. Hooks attached to it could transform the text of an assistant message as it was displayed, or hide that text.

The last change was to frontmatter, the metadata block of a skill or slash command. Both kinds of file could now set `disallowed-tools` there. The tools named in that field were removed from the model while the skill was active.

| Identifier | Where it was used | Effect in 2.1.152 |
|---|---|---|
| `/reload-skills` | Typed in a session | Re-scanned skill directories |
| `reloadSkills: true` | Returned by a `SessionStart` hook | Made hook-installed skills available in that session |
| `hookSpecificOutput.sessionTitle` | `SessionStart` hook output | Set the session title |
| `MessageDisplay` | Hook event | Transformed or hid displayed assistant text |
| `disallowed-tools` | Skill or slash command frontmatter | Removed tools while the skill was active |